**Documenting a reconciliation and finding root causes**

Two needs can remain after the books and the bank statement are reconciled. The first is a formal write-up to keep on file or hand to an auditor. The second is understanding why errors keep recurring, which can show in the expense categories that required the most adjustments. Both can be handled by continuing the conversation in Cowork, Claude's workspace: the user asks Claude for a reconciliation summary document, or for a look at adjustment patterns that points to recording problems to fix at their root.